**Q: Checking something about the discernment-nudge skill. If my first few messages are small talk and I only ask for real advice on turn five, can the follow-up questions still show up there?**

Yes. The skill, from Anthropic's anthropics/skills repository, has a "once per conversation" rule, and that rule only limits repeats. If Claude has not yet offered the nudge (its short follow-up questions), a qualifying answer on any turn, first or later, still gets one. After the nudge has been offered, Claude is told to stay silent on later turns even when a new answer would otherwise qualify. The skill's reasoning is that the user has already been invited to reflect, and repeating the invitation "turns a light suggestion into nagging."